**`created_at` and `filename`**

`created_at` in the Claude Compliance API's Get file metadata response (`GET /v1/compliance/apps/chats/files/{claude_file_id}`) is a string in date-time format that records when the file was created. `filename` in the same response is the display name of the file. It is a string when a name is set and null when there is none, so code that reads it has to handle null.

```json
{
  "filename": "quarterly_report.pdf",
  "created_at": "2024-01-15T10:30:00Z"
}
```